# Decision guide: which TypeScript Claude Agent SDK version does your host need?

Find your need below. The version given is the release of the TypeScript Claude Agent SDK that added the feature.

**You want to check permission rules or tool settings against real tool names.** Take 0.3.301, which added the exports `BUILTIN_TOOL_NAMES` (public built-in tool names) and `LEGACY_TOOL_NAME_ALIASES` (their earlier names).

**You want more plugin folders in a running session.** That is also 0.3.301, through `addPlugins` on `Query.reloadPlugins()`.

**You need the next run time of a cron job.** Version 0.3.299 added the optional `nextFireAt`, in epoch milliseconds, to CronCreate and CronList outputs.

**Your transport loses JSON object key order, and MCP form fields arrive shuffled.** Version 0.3.299 added `property_order` to the `elicitation` control request, holding field names in the MCP (Model Context Protocol) server's order.

**You want each background subagent's type without matching `task_started`.** Version 0.3.293 put an optional `subagent_type` on `background_tasks_changed` task entries.

**You need to know which subagent task launched a task.** Version 0.3.292 added `parent_task_id` to `task_started` events and `background_tasks_changed` entries.

**You must tell apart the runs of a resumed task.** Use `run_id` on background task events and `origin.runId` on task notifications, both from 0.3.292.

**You currently parse tool text or raw input.** Version 0.3.292 gave `ListAgents` typed `sections` and `notes` in its `tool_use_result`. It added `recipient_kind` to SendMessage `tool_use` inputs and made their top-level `approve` always a boolean. `ReadNotifications` output gained two optional fields, `read_at` and a per-notification `arrived_at`.